**My Claude org export link stopped working**

*I requested our organization's data export on Monday, got busy, and tried the emailed link on Wednesday. Nothing. I thought these links stayed good until you used them?*

They don't. The download link for a Claude organization data export expires 24 hours after it's created, so a Monday link is dead by Wednesday. It may also work only once, and you must be signed in to your account when you use it. As the Primary Owner of your Team or Enterprise plan, repeat the export process to get a new link; that fix applies whether the link expired or simply won't open. When the new email arrives, sign in and download the file right away.